**Permission policies: two consequences of the Bedrock defaults**

Permission policies decide whether an agent's tool call runs, waits for approval, or is denied. Claude Managed Agents on Amazon Bedrock (beta) gives toolsets defaults that differ from those on the Claude API, with effects in two directions. A call can run with nobody approving it, and a call can also stop and wait, so the client has to handle waiting calls. Code first written for the Claude API might have no such handling, since calls from the agent toolset (the agent's built-in tools) don't wait by default on that API.